**I've been asked to write our policy on which local MCP servers employees may use. What goes in it?**

Define approved sources. Publish a short allowlist of vetted local Model Context Protocol (MCP) servers, each with a pinned version, and alongside it the criteria a new server must meet to join the list:

- an identifiable publisher
- readable source code
- provenance metadata
- an SBOM (software bill of materials, a list of the components the server is built from)

Then make the approved path easier than the unapproved one. Users tend to install MCP servers the way they install editor extensions, without asking an administrator first, so the convenient option needs to be a server from your list.